**Timing reference: when each part of a Claude API stream reaches TypeScript code**

Not everything in a streamed Claude API response arrives at the same pace. A progress indicator or live view in a TypeScript app has to account for these differences.

| Content | How it appears | When it arrives | What controls it |
|---|---|---|---|
| Start of thinking or of the answer | `content_block_start`, with `event.content_block.type` of `"thinking"` or `"text"` | As the block begins | Nothing to set |
| Answer text | `content_block_delta` with `event.delta.type` of `"text_delta"`, read from `event.delta.text` | Piece by piece during generation | Nothing to set |
| Thinking summary | `content_block_delta` with `"thinking_delta"` | On Claude Opus 5.6 and Claude Sonnet 5.6, only after its thinking block finishes | `display: "summarized"` |
| Tool input | `input_json_delta` | One burst at the end, unless eager streaming is on | `eager_input_streaming: true` on the tool |

**Block starts.** These events suit status labels. Logging `[Thinking...]` when a `"thinking"` block opens gives the user a signal during the wait for a summary, and `[Response:]` can be logged when a `"text"` block opens.

**Answer text.** Writing each fragment with `process.stdout.write(event.delta.text)` is enough to print the response live.

**Thinking summaries.** They are off unless requested on Fable 5/5.1/5.2, Mythos 5/5.1/5.2, Opus 4.7+ and Sonnet 5+. On those models the default display is omitted and the thinking text is empty. The request needs `thinking: { type: "adaptive", display: "summarized" }`.

**Tool input.** These are the arguments Claude writes for a tool call. By default the API buffers each tool-input parameter. The `eager_input_streaming` flag belongs to the tool definition, and setting it to `true` streams the input as it is generated.